**Code review: a client built on every request (Anthropic Java SDK)**

Submitted code:

```java
Message summarize(MessageCreateParams params) {
    AnthropicClient client = AnthropicOkHttpClient.builder()
        .fromEnv()
        .baseUrl("https://example.com")
        .build();
    return client.messages().create(params);
}
```

The submitted launch script passes the key as `-Danthropic.apiKey=...`.

**Comment 1: one client per application.** This method constructs a new client each time it runs. A client in the Anthropic Java SDK carries a connection pool and thread pools, and those work more efficiently when requests share them. Build a single client at startup and hand it to the code that needs it.

**Comment 2: use `withOptions()` for the special base URL.** The extra client seems to exist only because this code path talks to a different address. `withOptions()`, available on any client or service, produces a variant with changed settings that still uses the same connection and thread pools:

```java
AnthropicClient client = AnthropicOkHttpClient.fromEnv();

AnthropicClient clientWithOptions = client.withOptions(optionsBuilder -> {
    optionsBuilder.baseUrl("https://example.com");
});
```

The shared `client` keeps its own configuration after this call, so other callers see no change.

**Comment 3: take the key off the command line.** A `-D` flag places the secret in the process's command line, which other users of the machine might be able to read. Set the `ANTHROPIC_API_KEY` environment variable instead and delete the flag.

**Comment 4: the key may be unnecessary.** The client must have some credential, since the Claude API rejects a request without one with a 401 error. It doesn't have to be an explicit key or token, though. If this service runs with Workload Identity Federation, or a developer has done a CLI sign-in, `fromEnv()` can find the credential there.